**Q: If my unattended Claude Code job passes all its tests, can't it just merge and deploy by itself?**

The recommendation is to keep a person on that last step. Before leaving a Claude Code run on its own, decide where its result goes and who signs off. The result should land in a defined place, such as a pull request, a comment, or a summary. A person then approves the merge, the deploy, or anything else that can't be taken back. The test suite covers a different need, which is letting Claude check its own work during the run, and human approval still comes at the end.